A language teacher who codes on weekends is prototyping a flashcard generator as a single web page. He wants the page to call Claude straight from the browser while he experiments, and he has been running a tiny relay server only to pass requests along.

The Claude API has supported use of the SDK in browsers since August 22, 2024. On that date it began returning CORS headers in its responses. CORS (cross-origin resource sharing) headers tell a browser that a page may read responses from another domain. Browser usage has to be enabled through an option that is set when the SDK is instantiated. In the JavaScript that runs on his page, the option is:

```javascript
dangerouslyAllowBrowser: true
```

With that set in the SDK instantiation, the flashcard page can call the Claude API from the browser.